**Q: Our Microsoft Foundry config names Claude Haiku 4.5 with no date on the end. Is that a typo? Same worry about our Bedrock setup.**

It is not a typo. On Microsoft Foundry the model ID for Claude Haiku 4.5 is the undated `claude-haiku-4-5`, and Claude Platform on AWS uses that identical string.

Amazon Bedrock also leaves the date off but adds a prefix, giving `anthropic.claude-haiku-4-5`. Be careful about which Bedrock you mean, though. The `bedrock-runtime` endpoint is listed as its own platform and has a longer, dated ID, `global.anthropic.claude-haiku-4-5-20251001-v1:0`. The model ID is the string that selects the model in a request, and it has to match the platform that receives the call.